**Claude Code gave me `API Error: Could not load AWS credentials`. Is AWS rejecting my request?**

No, AWS never saw it. That error means Claude Code was unable to get usable credentials from the AWS credential provider chain on the machine where it runs, so no request went out to your cloud provider. The Google counterpart, `API Error: Could not load Google Cloud credentials`, means the same for your Google application default credentials. The two look like this:

```text
API Error: Could not load AWS credentials · Could not load credentials from any providers. Check or refresh your AWS credentials and try again.
API Error: Could not load Google Cloud credentials · invalid_grant. Check or refresh your Google Cloud credentials and try again.
```